**What stops my loop from hanging forever if an async job dies after Claude has already ended its turn?**

Only a limit that you set. When Claude returns `stop_reason` `end_turn` while an async tool call on the Claude API is still running, your application waits for that call's result so that it can send it. Claude made no wait call in that response, so the waiting happens entirely in your code.

Choose the limit by your slowest tool: it should be longer than that tool takes. If your slowest custom tool needs 5 minutes, a 2-minute limit would cut off healthy work. Once the limit passes with calls still running, end those calls.